Sessions in Claude Managed Agents are independent of one another by default. Each new session begins with a fresh context, and whatever state the agent built up is gone when that session ends. A memory store, a beta resource made up of text documents that persist between sessions, changes this. Once a store is attached to a session, the agent has persistent memory, so information recorded in one session can be read again in a later one.